# Help desk reply: "We archived the tunnel. Are we finished?"

**Ticket.** A credential for our research preview MCP tunnel in claude.ai leaked. The page had a **Beta** badge and a **Tunnel token**, with no banner. We could show the token's value, so we revoked the Tunnels API keys, removed the connectors and archived the tunnel. What's left?

**Reply.** You chose the right procedure. The response for a research preview tunnel depends on the banner or token that its page shows, and the **Beta** badge plays no part. A **Tunnel token** means that your organization doesn't have access to MCP tunnels. Being able to show its value puts you on the "This is a beta tunnel" steps. Had you only been able to rotate it, you would have used the **Beta token** steps.

Two items remain.

**First, notify Anthropic.** You have done three of the four steps. The fourth is to contact your Anthropic account team. Because your page showed no banner, ask for access to MCP tunnels in the same message. You can't set up a new tunnel without that access.

**Second, work out what else could be exposed.** Take the first row that matches, if any does:

| Possibly exposed | Action |
|---|---|
| A private key, cluster, or host | Follow the response for a compromised MCP tunnel. It also covers an Owner's account that could be exposed. |
| An Owner's account only | Secure the account, then check each tunnel. |

If neither row applies, the four steps complete the response.